**Claude Opus 5 vision: retest workarounds, supply tools**

Claude Opus 5 is strong at understanding charts, documents and diagrams, and at visually replicating UIs and frontends. Two prompting consequences follow. Prompt-side vision workarounds tuned for prior models should be re-validated, because they might no longer be needed. Also, vision performance peaks when the model has tools to iteratively analyze, crop and visually verify its work, and such tool use is a more cost-effective lever than thinking alone.